A paralegal preparing a financing document worries that a comparison will catch edits in the body text but miss a changed figure in a table or a reworded footnote. Litera's listing in the Claude marketplace addresses this concern. According to Litera, its comparison engine is rules-based, was "refined over 30 years of legal comparison," and detects every change in text, tables, headers, footnotes, and more. Those are Litera's claims about its engine. To use it, the paralegal uploads two or more versions in Claude and asks Claude to compare them, then opens the resulting redline through the link to the Litera viewer. Her account needs a Practice of Law Pro or Advanced license for comparisons.